**The `legal/` folder of Anthropic's Legal Productivity Plugin**

The `legal/` folder contains Anthropic's Legal Productivity Plugin. Its README lays out the structure this way:

```
legal/
├── .claude-plugin/plugin.json
├── .mcp.json
├── README.md
├── commands/
│   ├── review-contract.md
│   ├── triage-nda.md
│   ├── vendor-check.md
│   ├── brief.md
│   └── respond.md
└── skills/
    ├── contract-review/SKILL.md
    ├── nda-triage/SKILL.md
    ├── compliance/SKILL.md
    ├── canned-responses/SKILL.md
    ├── legal-risk-assessment/SKILL.md
    └── meeting-briefing/SKILL.md
```

The `commands/` directory has five command files, and the `skills/` directory has a single `SKILL.md` for each skill. At the top level sit the README, the `.mcp.json` file and `.claude-plugin/plugin.json`.